Looking at his logs, Lars sees clients asking his ticketing server to describe itself again and again, even though the answer changes only when he deploys. He wants to tell them that the answer can be kept for a while.

In Model Context Protocol (MCP) version 2026-07-28, the `DiscoverResult` returned for `server/discover` has a required number field for this, `ttlMs`. It is a hint from the server stating how long, in milliseconds, the client MAY cache the response before re-fetching, and its semantics are analogous to HTTP Cache-Control max-age. To suggest one hour, Lars returns:

```json
"ttlMs": 3600000
```

The unit is milliseconds, so a value of 3600 would mean under four seconds. Because caching is permitted rather than demanded, some clients may still come back sooner.